Over a year of client projects, consultant Felix has added several plugin catalogs to Claude Code. He no longer remembers which ones he registered or where each comes from, and he has started keeping guesses in a text file.

Claude Code already keeps that list. These catalogs are called marketplaces, and the **Marketplaces** tab in the `/plugin` panel shows every one he registered, along with its source. He runs `/plugin` in a session, goes to that tab, and selects a marketplace. From there he can:

* browse its plugins
* update its listing
* turn auto-update on or off
* remove it

Removing a marketplace can uninstall the plugins he installed from it, and the **Remove marketplace** option lists those plugins before he confirms.